Staff using an internal HR bot complain that it's slow, and its maintainer finds that it looks up one employee, waits for the model, then looks up the next. Programmatic Tool Calling (PTC) on the Claude API addresses this. Claude writes code that calls tools in the code execution environment without a model round-trip per call, which substantially reduces end-to-end latency for multiple tool calls. That code can also run calls in parallel with asyncio.

In the Claude Cookbook's Python example (November 24, 2025; Python 3.11 or higher, Anthropic Python SDK >= 0.72), `claude-sonnet-4-6` wrote this pattern inside `async def main()`:

```python
import asyncio

async def main():
    exceeded_ids = ['ENG001', 'ENG003', 'ENG007']
    budget_tasks = [
        get_custom_budget({'user_id': emp_id})
        for emp_id in exceeded_ids
    ]
    budget_results = await asyncio.gather(*budget_tasks)
```

The list holds one `get_custom_budget` call per employee, and `asyncio.gather` runs them together and collects the results.